A university's central IT office needs one line per school (engineering, business, law) showing what each spent on Claude in October. The schools have their own organizations, linked as children of the university's.

With a `read:analytics` key created at the parent organization level, the Python SDK gets this from the cost endpoint of the beta Usage and Cost Analytics API:

```python
client = anthropic.Anthropic()

rows = client.beta.organization.analytics.cost.list(
    starting_at="2026-10-01T00:00:00Z",
    ending_at="2026-11-01T00:00:00Z",
    group_by=["organization_id"],
    limit=100,
)

for row in rows:
    print(f"{row.group.organization_id}: {row.cost.amount} cents")
```

`ending_at` is exclusive, so November 1 closes the range on all of October. Grouping by `organization_id`, which only a parent's key may do, stops the schools from being summed together. `row.cost.amount` is a decimal string in cents: `"41280.000000"` means $412.80 USD. The SDK adds the beta header and fetches further pages, so `limit=100` only sets the page size.